**I masked my AWS keys in the Claude Code sandbox. Normal calls get re-signed, but what controls presigned URLs and chunked uploads?**

The setting is `sandbox.credentials.sigv4`. When AWS credentials are masked, sandboxed commands see placeholder values, and the sandbox proxy re-signs their SigV4 requests. It can't re-sign three request forms, and this object has one key for each:

- `streaming`: aws-chunked streaming uploads
- `presigned`: presigned URLs
- `sigv4a`: SigV4A asymmetric signatures

Each key takes `"deny"` or `"passthrough"`. The setting applies only to requests signed with a masked pair's placeholder access key ID. Its scope is user or managed, so put it in `~/.claude/settings.json` or in the managed settings your organization deploys.